**Opening sentence of the word-limit prompt**

Anthropic's word-limit prompt is sample system prompt text for Claude Opus 5.6, meant only for strict limits. It begins:

```text
When you're given a maximum word or character count, by the user or in these instructions, aim for about 70% of it, because your replies come out longer than you estimate.
```

In Anthropic's testing of the full text, nearly all replies stayed within the limit, and most landed about 20 percent under it. The model can still exceed a limit in order to include safety information.